**Q: I got the Ruby MCP weather server running, but forecasts stop after five entries. Did I break something? And when does this tool actually fail?**

Nothing is broken. `get_forecast` in the Model Context Protocol (MCP) weather tutorial deliberately keeps the next 5 periods from the National Weather Service data:

```ruby
periods = (forecast_data.dig("properties", "periods") || []).first(5)
return error_response("No forecast periods available.") if periods.empty?
```

Its code returns an error in three cases:

- The points lookup gives no forecast URL: "Unable to fetch forecast data for this location."
- The detailed forecast can't be fetched: "Unable to fetch detailed forecast."
- The list of periods is empty: "No forecast periods available."

`error_response(text)` is a helper that returns `MCP::Tool::Response.new([{ type: "text", text: text }], error: true)` from the Ruby MCP SDK, so the client gets a result marked as an error.